**Q: In the single-agent-loop-kit support desk example, I assume the agent runs an eligibility check first and only then opens the return. Right?**

No. The `returns` skill, in the `single_loop/` version of the Tamberwick Home example in Anthropic's anthropics/single-agent-loop-kit repository, directs the agent to start a return with the `start_return` tool. That tool applies the return policy itself and refuses when an order does not qualify. In the skill's words, "there is no separate eligibility step." Suppose a customer wants to send back an item that the made-up company's policy excludes. The agent does not need a preliminary check, because `start_return` makes the decision and declines the return.